ory-contribute-integration is a skill in the Ory Agent Plugin for Claude Code that authors a new Ory Network integration as a contribution to the public ory/integrates repository. Its description directs it at users who want to contribute an integration back to Ory. It differs from the plugin's ory-build-integration skill, which wires an integration into the user's own application.